Setting `ANTHROPIC_LOG` in the environment turns on logging in the Anthropic Python SDK, which relies on Python's standard library `logging` module. The variable takes `info` or `debug`. With `info`, each request produces a log line. With `debug`, request bodies are logged too, so prompts show up in the output. Credentials can also appear in debug logs, which therefore have to stay private.

```bash
export ANTHROPIC_LOG=debug
```